**I've got an orchestrator delegating to several cheap workers in one Managed Agents session. How can I tell how much of the bill is the orchestrator and how much is the workers?**

List the session's threads and sort them by `parent_thread_id`. The primary thread, where that field is `None`, is the orchestrator. Every thread that has a parent is a worker. With the Python SDK's beta API:

```python
threads = list(client.beta.sessions.threads.list(session_id, betas=BETAS))
primary = next(t for t in threads if t.parent_thread_id is None)
workers = [t for t in threads if t.parent_thread_id is not None]
```

`BETAS` holds the beta flags. Each thread reports its own `usage.list_cost`, so `primary.usage.list_cost` is the orchestrator's cost and the workers' values add up to their portion. The same code runs on a solo-agent session, which simply has no child threads, leaving `workers` empty.